A game studio's tools programmer runs long agent conversations that get woken up several times. He worries that each wake-up will launch another machine for the same conversation, and that a malformed job might get executed anyway.

In the Modal self-hosted sandbox demo from Anthropic's claude-quickstarts repository, the webhook app `modal_sandbox_webhook.py` handles both cases. A work item is a queued unit of work for a managed-agent session, and the app skips any work item whose environment is wrong or whose ID has the wrong shape. When a session already has a live Modal Sandbox, the app reuses it instead of starting a second one.

He can watch this with `modal app logs self-hosted-sandboxes`. A newly started Sandbox appears in a line like this:

```
[webhook] work=... session=... sandbox=sb-... (created)
```